**Does the /draft-response skill want daily follow-ups on every open support issue?**

Only on critical ones. The follow-up cadence in `/draft-response`, a skill in Anthropic's customer-support plugin, splits open support issues in two. A critical issue gets a follow-up daily until it is resolved, while a standard issue gets one every 2-3 days. Unanswered questions have their own row in the cadence, with a follow-up after 2-3 business days. The wording differs between those last two timings: business days are specified for the unanswered question, and the standard open issue is given simply as 2-3 days.